**Q: Honestly, why did Zoom bother with a second scope system? `meeting:write:admin` does everything I want already.**

Doing everything is the problem that Granular scopes address. According to the scopes architecture guide in the partner-built Zoom plugin (Anthropic's knowledge-work-plugins repository), Classic scopes are broad: `meeting:write:admin` grants all meeting write permissions account-wide, including create, update, delete and settings.

Granular scopes split that access into specific pieces:

- `meeting:write:meeting:admin` only creates or updates meetings.
- `meeting:delete:meeting:admin` only deletes meetings.
- `meeting:write:settings:admin` only updates settings.

The guide applies the principle of least privilege, which it puts as "Request only the granular scopes you need." An app that only creates and updates meetings can ask for the first scope and hold no permission to delete them.